**Briefing: who claims what about time saved with Nevis**

Nevis is a Claude-powered platform that automates administrative work for financial advisors. Anthropic's case study contains several figures about time and scale. They come from different speakers, and most describe expectations.

**The current cost, from a customer.** Michael Dodds, President and Financial Advisor at Dodds Wealth, described two daily burdens at his firm. Each advisor spends 1-2 hours a day managing data input into the CRM, the customer relationship management system. Each member of the operations team then spends 2-3 hours a day entering that information into the firm's custodial platform. Dodds said Nevis is fixing this and called it "a strategic step forward for our growth."

**The saving per advisor, from Nevis.** The company expects the average advisor on its platform to save more than five hours per week. Over time, this should let an advisor go from 100 clients to more than 200, doubling capacity while maintaining service levels.

**The saving per firm, from a second customer.** Dave Breslin, Executive Vice President at GC Wealth, said: "We expect Nevis to eliminate thousands of hours of manual work across the firm. That will free up advisors to spend more time with clients and less time on routine operational tasks."

**The future scale, from the CEO.** Mark Swan, CEO and co-founder of Nevis, expects Claude to power a growing share of the platform as it scales, from meeting intelligence to agentic processes. He sees Claude running some of Nevis's most advanced AI agents, which would enable fully autonomous operational pipelines supporting thousands of financial advisors across the US.